The ad-library skill belongs to Ad Library by Markifact, a plugin in the Claude marketplace. It searches public ad libraries through Markifact. Its description says to use it for competitor ad research, and names these libraries: the Meta Ad Library (Facebook and Instagram), Google Ads Transparency Center, TikTok Ad Library and LinkedIn Ad Library.